**Q: Identical request body, two results: Claude Opus 5 calls my tool, and Claude Opus 5.5 gives a 400. I'm naming the tool in `tool_choice`. Is this a bug?**

No, this is a model-specific restriction in the Claude API. Naming a tool with `{"type": "tool", "name": "..."}`, or requiring some tool with `{"type": "any"}`, is forced tool use, and support for it depends on the model.

- **Accept `any` and `tool`:** Claude Fable 5 and Claude Opus 5.
- **Reject them with a 400:** Claude Fable 5.1 and 5.2, Claude Mythos 5.1 and 5.2, Claude Opus 5.5 and 5.6, and Claude Sonnet 5.5 and 5.6.

If one code path serves both of your models, `{"type": "auto"}` works on each, though it does not guarantee a call.